**Which file holds the `mcp-proxy` settings? And does a running MCP tunnel pick up my edit once I save?**

The file depends on how you deployed the Claude Enterprise MCP tunnel stack. With Docker Compose, the settings for `mcp-proxy`, the stack's proxy, live in `config/mcp-proxy.yaml`. With Helm, they go in `values.yaml`, nested under `gateway.config`. Setting the log level on Helm looks like this:

```yaml
gateway:
  config:
    log_level: debug
```

On Docker Compose, the same setting is just `log_level: debug` in `config/mcp-proxy.yaml`.

Saving the file is only the first step. After you edit any setting on a running install, you have to apply the change to put it in use.